Subsection 8.3.7, Reporting Events to Participants, in Anthropic's clinical-trial-protocol skill names three triggers: new safety information that may affect risk/benefit or willingness to participate, a Suspected Unexpected Serious Adverse Reaction (SUSAR) at this or another site, and a protocol amendment addressing new risks. The investigator notifies participants, provides a written summary, allows questions and documents the notification. If new risks are identified, the consent form is amended and submitted to the institutional review board (IRB) for approval, and enrolled participants are re-consented. Participants always have the right to withdraw.